**Beta header on the retry only?**

*I assumed the fallback credit header matters just when redeeming, so our code adds it to the retry. But the refusals from the Claude API have no token field at all. What am I missing?*

The header is going on too late. Fallback credit is a beta, and `fallback-credit-2026-07-01` has to be on the first request, the one that ends up refused. A missing token field on the refusal is fixed by sending the beta there:

```text
anthropic-beta: fallback-credit-2026-07-01
```

Leave it on the retry as well, because a beta present on only one of the two requests can fail the match between them. For refusals you've already received with no token, retry without one.